Wrong domain or ID is the reference topic for MCP tunnels in Claude Enterprise that explains how to correct a value that setup stored. Setup is performed by `setup`, the setup component of the tunnel stack that an organization deploys on Kubernetes or on a Linux host. If the domain or the ID that it stored is wrong, the stored value can be corrected.